**estate-and-tax-brief: what the skill produces**

The estate-and-tax-brief skill is one of the workflows in Claude for Financial Advisors, a plugin from Anthropic published in the GitHub repository anthropics/claude-for-financial-advisors. It prepares a meeting-ready estate and tax brief for a single household. The brief is meant to give a financial advisor a clear read on one question: whether the household's accounts are actually set up the way its estate plan intends. The skill is written as plain instructions that Claude follows when an advisor runs it.